**Size and count ceilings: a reference card for self-hosted Claude Managed Agents**

The Git, web tool and skill settings of a self-hosted Claude Managed Agents server include six numeric ceilings. They differ in unit and in what they count.

| Setting | Counts | Default | Bounds |
| --- | --- | --- | --- |
| `git.max_concurrent_transfers` | Git requests on one server at once | `32` | Minimum `1` |
| `git.max_push_bytes` | Bytes in one push | `2147483648` (2 GiB) | Minimum `1048576` |
| `git.max_session_transfer_bytes` | Git bytes on one server for one session | `8589934592` (8 GiB) | `0`, or at least `1048576` |
| `web_tools.max_content_tokens` | Tokens of one page from `web_fetch` | None | |
| `skills.max_name_chars` | Length of a `SKILL.md` `name` | `64` | Maximum `255` |
| `skills.max_description_chars` | Length of a `SKILL.md` `description` | `1024` | |

The session ceiling sums both directions, so a 5 GiB download and 3 GiB of pushes together reach the default. From then on, the server answers the session's Git requests with a `403`. The total isn't kept for the session's whole life: it restarts at zero each time a sandbox picks up the session. A value of `0` means no limit for this setting, while the push and concurrency settings have nonzero minimums.

The token ceiling applies per fetched page and limits what `web_fetch` returns to the model. Setting it also switches the default of `web_tools.enabled` to `true`.

The matching environment variables are `CMA_GIT__MAX_CONCURRENT_TRANSFERS`, `CMA_GIT__MAX_PUSH_BYTES`, `CMA_GIT__MAX_SESSION_TRANSFER_BYTES`, `CMA_WEB_TOOLS__MAX_CONTENT_TOKENS`, `CMA_SKILLS__MAX_NAME_CHARS` and `CMA_SKILLS__MAX_DESCRIPTION_CHARS`.